Kenji's workstation has collected several Pythons over the years. Typing `python3` starts an old release, while a newer one answers to `python3.12`. He considers rewriting his shell aliases so that Claude Code's automatic security reviews will use the newer one.

He doesn't need to. The security-guidance plugin for Claude Code picks its interpreter in a set order. It prefers the versioned interpreters, `python3.13` through `python3.10`. Only after those does it fall back to `python3`, `python` and `py -3`.

With `python3.12` on his `PATH`, the plugin prefers it over the older `python3`. That matters because the plugin's agentic commit review needs Python 3.10 or later, as do all its model-backed reviews on third-party providers such as Amazon Bedrock or Google Cloud's Agent Platform. The overall minimum is Python 3.7.